Before adding a plugin for his agency's team, a web developer named Tunde wants an exact inventory of what comes with it, so he can write a one-page guide telling colleagues which piece fits which client problem.

The Claude marketplace listing for WordPress Lead Generation & CRO - Automations.app names six skills under "What's included":

- `wordpress-blog-traffic-lead-capture` turns blog traffic into relevant opt-ins.
- `wordpress-contact-quote-form-optimizer` improves contact, demo or quote forms.
- `wordpress-lead-follow-up-builder` drafts follow-up for inquiries, demos, quotes or downloads.
- `wordpress-lead-generation-audit` audits an exact public URL.
- `wordpress-lead-quality-attribution` measures qualified leads from aggregate reports.
- `wordpress-missing-leads-troubleshooter` diagnoses forms whose leads or notifications go missing.

All six names begin with `wordpress-`. Tunde can copy them into his guide as written, and note that CRO in the plugin's title stands for conversion rate optimization.